**Why a faster token rate may not finish first**

Time spent writing on the Claude API depends on both the token rate and the number of tokens, and a model can win on one while losing on the other. The Claude Cookbook's November 2, 2026 latency eval showed this at medium effort: Opus 5.5 needed 856 output tokens per task and Sonnet 5.5 needed 870, while one model needed 2,492 for the same tasks. That model was Haiku 5.5, which also had the highest output tokens per second of the three.